Outputs as long as 300k tokens are possible in beta on the Message Batches API for certain models. The Opus models covered are Claude Opus 5.5, 5, 4.8, 4.7, and 4.6. The Sonnet models are Claude Sonnet 5.5, 5, and 4.6, and Claude Haiku 5.5 is included too, whereas Claude Mythos 5.1 is not listed. Batch requests unlock the higher limit with the beta header `output-300k-2026-03-24`.